The clinical-note-extract skill, part of Anthropic's experimental Claude for Healthcare plugin, takes two inputs: one or more clinical notes and a schema listing the variables to extract. It returns one record per note. Each field in a record carries its value together with the verbatim source span, the exact text of the note that supports the value. When a note has no value for a field, the skill does not guess; it records an explicit null along with a reason.